An operations analyst at a small marketing agency is tired of assembling the same client summary by hand every week. He also wants to be warned when the numbers move, so that he does not have to remember to check them. The numbers in question are his Profound data.

The Profound plugin for Claude speaks to both wishes. According to its Claude marketplace listing, the plugin can be used to "Build automated reports, alerts, and other workflows to power your marketing data." A report would cover the weekly summary, an alert would cover the warning, and "other workflows" is the listing's term for the remaining uses. The listing says the plugin reaches Profound's visibility, citations and AI bot traffic data directly from Claude, which is the material such reports and alerts would draw on. He adds it from the listing with the "Add to Claude" button.